Two side effects led to a revert in Claude Code 2.1.260. The command `npm run build` was denied in every mode when a `Read(./**/build/**)` rule was present, and `cd … && grep` triggered a prompt even when auto mode was on. Both came from a change in release 2.1.259 that applied `Read()` deny rules to the arguments of Bash commands, and 2.1.260 took that change back out.